`capabilities.thinking.types` comes from Claude Platform's Models API and shows which values of the Messages API `thinking.type` field a model supports. Read every key by itself. Support for a type doesn't guarantee that a request succeeds, because another setting can still get it rejected. Effort level is one such setting: Claude Opus 5 accepts `"disabled"` at `high` effort or lower and returns a 400 error for it at `xhigh` or `max`.